"How do I know whether it went online or answered from memory?" asks a travel agent who uses Claude to check festival dates for clients. Web search in Claude, available with supported models such as Sonnet 4.6, makes the process visible. When Claude searches, three things happen:

1. An indicator shows that Claude is searching the web.
2. Claude processes multiple sources to find relevant content.
3. Claude gives a conversational response with direct citations to sources, source links for further reading, and relevant quotes when appropriate.

The agent can watch for the indicator, then follow the links to confirm a date before booking. Search times may vary with query complexity. She turns the feature on with the "+" button in the lower left corner of the chat window, then "Web search"; the new Claude experience has no toggle.